Fatima Sabar, CEO and Founder of Bluenote, stated the problem that her company's Claude-powered agents address this way: "No PhD scientist with 20 years of experience wants to spend half their time on FDA paperwork." According to Anthropic's case study, Bluenote integrates with clients' existing systems and data warehouses, meeting subject matter experts where and how they work without disrupting established practices or compromising regulatory standards.